**We want Claude to answer in a Slack channel that has a guest. I see "Channel only" and "Allow". Don't both just turn it on?**

Both let Claude reply, but they differ in what Claude can reach. These are two options of the **Allow Claude to respond to guests** setting in Claude Tag, the Slack integration in beta for Team and Enterprise plans. With **Channel only**, Claude responds, but for as long as a guest is present it operates with channel-only access. With **Allow**, Claude works exactly as it would in a channel without guests, using all the access configured for it. Choose Channel only for replies with narrower access, and Allow when the full setup should apply. The third option, **Restrict**, is the default and blocks Claude from guest channels altogether.